**I've got streaming from Claude working in Ruby, but I only want the words on screen. Do I really have to pick through every event and pull out the text by hand?**

You don't. In the Anthropic Ruby SDK, `anthropic.messages.stream(...)` comes with streaming helpers, and `stream.text` is the one that fits: it lets you iterate over the streamed text directly.

```ruby
anthropic = Anthropic::Client.new
stream = anthropic.messages.stream(
  max_tokens: 1024,
  messages: [{role: :user, content: "Say hello there!"}],
  model: Anthropic::Model::CLAUDE_OPUS_5_6
)

stream.text.each { |text| print(text) }
```

Text iteration is one convenience among several. The helpers exposed by `messages.stream` also include accumulation and events that are specific to the SDK.